**Q: I'm writing input checks for a wrapper around the Claude API's Skills endpoints. The skill ID I've seen starts with `skill_` followed by a run of characters. Is it safe to enforce that prefix and length with a regex before calling Get Skill Version?**

No, don't hard-code that shape. In the beta Get Skill Version endpoint (`GET /v1/skills/{skill_id}/versions/{version}`), `skill_id` is a string path parameter that uniquely identifies the skill. A value like `skill_01JAbcdefghijklmnopqrstuvw` is only an example of one. Both the format and the length of skill IDs may change over time, so a strict pattern that passes today could reject a valid ID later. Treat the ID as an opaque string and pass it into the path unchanged.